The social-content-engine skill in Anthropic's small-business plugin limits Claude to prices that the Shopify connector actually returned. The number is to be copied unchanged from the API response, with no rounding, no conversion and no inferred sale price. The skill calls a wrong price in a public post "the most expensive error this skill can make", because the owner cannot quietly fix it after a hundred people have seen it.